**Can a turn-scoped message also remove a tool for just that turn?**

*I love `clear_at`. Could one self-clearing system message warn Claude, drop a tool and set `output_config`, all temporarily?*

No. A turn-scoped system message, one with `clear_at: "next_user_message"` in the Claude Messages API, holds text only. `tool_addition`, `tool_removal`, `output_config` and `cache_control` are all rejected on it. Tool changes and `output_config` need a separate `role: "system"` message without `clear_at`. The warning alone works:

```json
{"role": "system", "clear_at": "next_user_message", "content": "Confirm before deleting files."}
```

`clear_at` requires the beta header `mid-conversation-system-clear-at-2026-08-21` in `anthropic-beta`. Once the message has cleared, keep sending it in `messages` byte-for-byte on later requests, without dropping or rewriting it.